A chat interface built on Claude Managed Agents doesn't have to hold the user's text until the agent finishes. With async tools (beta), waiting for idle is unnecessary: input can go to the agent while calls are open, and even at `requires_action`. The event that carries it is `user.message`. Client code should still expect an occasional refusal, since the API rejects a message in a few cases.